Host attributes can be absent from Claude Code's OpenTelemetry output although `OTEL_RESOURCE_INCLUDE_HOST=1` is correctly in place on v2.1.326 or later. Two configuration details explain it. First, a per-signal endpoint such as `OTEL_EXPORTER_OTLP_METRICS_ENDPOINT` may hold an address with no scheme; `10.0.0.1:4317` must be written `http://10.0.0.1:4317`. Second, the `console` exporter may be listed for some signal. Your other exporters receive `host.name` and `host.id` after you delete `console` from `OTEL_TRACES_EXPORTER`, `OTEL_LOGS_EXPORTER`, and `OTEL_METRICS_EXPORTER`.